`User.Read` and `offline_access` are the two Microsoft Graph delegated permissions that the Claude for Government Microsoft 365 connector for Claude Desktop requests at every sign-in. In the Entra app's **API permissions** page, the first is under **User** and the second under **OpenId permissions**. Both need approval no matter what is chosen under **Access** on the Config page. Every permission planned for **Access** has to be added to the app as well.